**Q: Which tools does the external contributor review example for Claude Code Action allow?**

Three, passed with the `--allowedTools` flag through the action's `claude_args` input. In the solutions guide of `anthropics/claude-code-action`, the "Review PRs from External Contributors" workflow sets:

```yaml
claude_args: |
  --allowedTools "mcp__github_inline_comment__create_inline_comment,Bash(gh pr comment:*),Bash(gh pr view:*)"
```

The first entry, `mcp__github_inline_comment__create_inline_comment`, is the tool for inline comments, which the prompt asks Claude to use for code-specific feedback. The other two are Bash patterns covering the `gh pr comment` and `gh pr view` commands. As written, this workflow doesn't run Claude on pull requests from forks, and the guide advises reading the action's Security documentation before allowing them.